**Q: What actually happens when someone contacts Lyft's AI support assistant, and how quick is it?**

Lyft's AI assistant, which is powered by Claude, greets the customer by name and investigates that person's specific situation. According to Anthropic's case study on Lyft, it then resolves issues in seconds rather than minutes. The comparison given is with the earlier process, in which the same issues required a 5-to-10-minute wait followed by extended back-and-forth. The assistant serves riders and drivers alike, and cases that call for human judgment, such as safety concerns, are routed to human agents instead.